If your organization calls Claude on AWS or Google Cloud and wants spans in its observability platform, check which offering you use. Claude Platform on AWS supports sending them, and so does Claude Models on Google Cloud (Anthropic managed), alongside the Claude API itself. On all three, the capability is OpenTelemetry export, and its status is stable rather than beta.